While testing an inventory-sync agent for a warehouse app, a developer waited for an approval prompt before the agent's script contacted a supplier's API. No prompt came, and the request had already gone out.

This is the default behavior in Claude Managed Agents (beta). A permission policy decides whether a tool call needs approval, and the agent toolset's default policy is `always_allow`. Commands from the `bash` tool therefore run without approval. When the cloud environment also uses `unrestricted` networking, which permits requests to any host outside a general safety blocklist, nothing pauses those outbound requests by default.

The developer has two controls to adjust. One is the `bash` tool's permission policy, which can be set to `always_ask` or `auto`. The other is the environment's networking: `limited` mode with the supplier's host in `allowed_hosts` narrows where requests can go.